Passing contract text to a tool without shell escaping is possible in the Contract Reasoning server through the `<tool> -` form, which takes the JSON from stdin by way of a heredoc. The JSON can also go inline for a single command-line tool call:

```
src/index.mjs <tool> '<json>'
```

With no arguments, the same program serves MCP over stdio. All three modes belong to `src/index.mjs` under `servers/documents/` in Claude for Healthcare, Anthropic's experimental plugin.